**Q: I'm passing each customer's email address as their user ID so that it shows up on Claude API traces, but `user.id` is missing from the spans. What's wrong?**

The email address is the cause. Do not put an email address in this value: to protect user privacy, the Claude API drops any `user.id` that contains one. Use an end-user ID with no email address in it.

Send the ID in the request's W3C `baggage` header. It then appears as the string attribute `user.id` on the request's API span (the OpenTelemetry span that the Claude API emits for the request) and on the API spans under it. There is an exception for turns, so don't count on finding it on every API span.